Lena accepted the whole permission list during setup and now wants Claude to read the nonprofit's mail and files without changing them. For the remote Microsoft 365 connector in Claude Desktop on 3P, she revokes the tenant-wide write scopes (permissions such as `Mail.Send`), which needs the Cloud Application Administrator or Application Administrator role:

1. In the Microsoft Entra admin center, go to **Enterprise applications** and remove the application type filter.
2. Search for and open **M365 MCP Server for Claude**.
3. Go to **Permissions** and open **Admin consent**, which shows permissions approved for the whole tenant.
4. For each write scope in the Microsoft Graph list, select it, select **…**, select **Revoke permission**, and confirm.

If the tenant allows user consent, Lena also requires assignment on the app, so that only an administrator can approve its permissions. The revocation affects claude.ai users in the tenant too, and individual grants on the **User consent** tab are removed separately.